**`handle_tool_use`: formatted premium or exception**

`handle_tool_use` has two outcomes in the Python `ChatBot` class of Anthropic's customer support agent guide. For the name `get_quote`, it runs the quoting function and formats the premium with two decimals in a readable sentence. That sentence becomes the content of the `tool_result` block, which carries tool output back to Claude. Any other name raises an exception.

```python
def handle_tool_use(self, func_name, func_params):
    if func_name == "get_quote":
        premium = get_quote(**func_params)
        return f"Quote generated: ${premium:.2f} per month"

    raise Exception("An unexpected tool was used")
```